Inside `tool_actions`, a Claude Code Analytics API record lists four Claude Code tools, each with the number of proposals the user `accepted` and `rejected`. The keys are `edit_tool` for Edit, `multi_edit_tool` for MultiEdit, `write_tool` for Write and `notebook_edit_tool` for NotebookEdit. In the sample below, the user accepted 45 Edit proposals and rejected 5.

```json
"tool_actions": {
  "edit_tool": { "accepted": 45, "rejected": 5 },
  "multi_edit_tool": { "accepted": 12, "rejected": 2 },
  "write_tool": { "accepted": 8, "rejected": 1 },
  "notebook_edit_tool": { "accepted": 3, "rejected": 0 }
}
```